An open-source maintainer, Lucas, wants one function in his Claude Code mod to fire for Bash calls, for file changes made through Edit or Write, and for everything from his GitHub MCP server, whose tool names he doesn't want to list individually.

A matcher, the filter object given as the second argument to `on`, accepts three kinds of field: a single value, an array of allowed values, or a regular expression.

```javascript
on('tool.call', { tool: 'Bash' }, hook)
on('tool.call', { tool: ['Edit', 'Write'] }, hook)
on('tool.call', { tool: /^mcp__github__/ }, hook)
```

The string matches Bash calls only. The array matches both Edit and Write calls. The regular expression matches any tool whose name begins with `mcp__github__`, which is every tool of that one MCP server. `hook` runs once for each such call and is skipped for other tools, such as Read.